A game studio's producer wants a session count per project. The developer decides to skip server-side filtering, fetch the whole list of cloud sessions once, and group the results locally. He assumes the totals will be the same either way.

That assumption is unsafe on the Claude Compliance API. The remote session list, `GET /v1/compliance/apps/sessions/remote`, leaves out some sessions when it is called without the `project_ids[]` filter. Grouping the unfiltered results by each session's `claude_project_id` is therefore not a complete substitute for filtering.

Where the filter applies, he should send `project_ids[]` with exactly one `organization_ids[]` value and no `user_ids[]`. Local matching is the fallback when the filter returns a 400, either for a classic project ID or because the named projects together hold more than 5,000 sessions. Counts built from that fallback should be labelled as possibly incomplete.